# Mentoring note: looping over organizations on the Security posture endpoint

You asked whether a job can call the Compliance API's Security posture endpoint for each linked organization in a tight loop and simply retry whatever fails. On Claude Platform, three behaviors make that expensive.

First, the endpoint is metered twice. Your parent organization has a shared limit of 600 requests per minute for all `/v1/compliance/*` traffic, and Security posture has a lower limit keyed to the same parent. Any call that gets past the shared limit is counted by the endpoint's limit as well. If the lower limit rejects it, the shared request is already gone, so hammering the endpoint drains budget that your other jobs depend on.

Second, some 404s are billed to both limits. That happens in three situations: Security posture isn't available to the organization you requested, the Security posture page has been turned off for that organization, or the endpoint doesn't serve it.

Third, the usual rule for server errors has an exception here. Across the Compliance API, a 500 without `x-should-retry: false` is transient, and so in general are 502, 503, 504 and 529; you retry them with exponential backoff from 1 second, doubling up to 60 seconds. A Security posture 503 falls outside that rule, since it can keep recurring for one organization. Don't let the loop stall on it.

If this retry code gets reused on other endpoints, three more 503s are excluded: certain local session 503s tied to an organization's settings or encryption key rather than load, code `deletion_not_run` with `x-should-retry: false`, and code `organization_data_location_unknown`. Those codes appear in `error.details.error_code`.